An appliance maker wants to fill its help center with answers to a long list of customer questions, all drawn from one thick dishwasher manual. Nobody needs the answers immediately.

A Message Batch with prompt caching suits this. The Message Batches API handles requests asynchronously at 50% of standard prices, and `cache_control` marks the manual for caching. With the Anthropic Python SDK, a list comprehension builds one request per question:

```python
shared_system = [
    {"type": "text", "text": "Answer from this manual."},
    {"type": "text", "text": large_document_text,
     "cache_control": {"type": "ephemeral"}}
]

message_batch = client.messages.batches.create(
    requests=[
        Request(
            custom_id=f"analysis-{i}",
            params=MessageCreateParamsNonStreaming(
                model="claude-opus-5-6",
                max_tokens=16000,
                system=shared_system,
                messages=[{"role": "user", "content": question}]
            )
        )
        for i, question in enumerate(questions)
    ]
)
```

`enumerate(questions)` supplies an index for each `custom_id`, the label that identifies a request. The cached system prompt stays identical across requests, and only the user message changes.